Claude for Manufacturing is a plugin that Anthropic launched on November 12, 2026. It includes 17 skills and four connectors, the links through which Claude reaches a manufacturer's existing software. The plugin helps manufacturers draft quotes, quality reports and supplier requests from the systems they already run. Its skills cover work that ranges from pricing a new job to diagnosing a stopped machine.